**An unrestricted built-in browser on older console-managed devices**

An older copy of Claude Desktop on third-party (3P) can end up with no limit on the sites Claude opens in its built-in browser, even though an administrator filled in an egress allowlist. This happens when the version is earlier than 20.3155.0 and every entry in the administrator's list is an object, such as `{ "host": "$packageManagers", "surfaces": ["claude", "code"] }`. Objects are never sent to those versions, so with nothing else to send, no list arrives. The sender is the Enterprise Admin Console, and the key is `allowedEgressHosts`. Roll out 20.3155.0 or later before using objects.